With cache diagnostics, the Claude API itself locates the cause of a prompt cache miss. Prompt caching reuses a stored prompt prefix only when a later request matches it, so a miss often traces back to a difference between two calls. The feature compares consecutive requests and reports where the prefix diverged. It takes care of many of the steps a developer would otherwise work through by hand on the troubleshooting checklist, though many is not all of them.